The enrollment of a parent organization in centralized management produces an activity in the Claude Compliance API. Reading it from `GET /v1/compliance/activities`, a caller gets the enrolled parent organization from the string field `parent_organization_id`, along with an `actor` object for the activity. Both fields are part of every such record. The activity's schema name is `ParentOrganizationCentralizedManagementEnrolled`, and the value in its `type` field is `parent_organization_centralized_management_enrolled`.